**Q: My assumption is that AI-generated slides and Word files always arrive half-finished and need a couple of rounds of fixing. Any reason to expect better from Claude Opus 5.5?**

There is. Claude Opus 5.5 is stronger at two related things: producing document and slide output, and reviewing that output itself. As a result, the files it creates come back more complete and more correct on the first pass. This matters most for jobs that end in finished files, such as using Claude Cowork to turn one textbook spread into a slide deck plus several reading handouts. To get this behavior, check that the model picker is set to Opus 5.5 before you send the request.